A two-person startup wraps a help desk product in an MCP server. One customer's agent asks for new tickets on a timer, another keeps a connection open, and a third wants a callback to its own URL. The lead developer has sketched three separate code paths.

The MCP Events Extension (SEP-3415, created 2026-10-05, status Final) covers these cases with its poll, push and webhook delivery modes. Its non-normative server SDK guidance says that implementing events should be as simple as implementing tools. The author writes one check function, which looks for changes since a cursor, the opaque server-defined marker of where the client left off. That single function backs all three modes.

An SDK following the guidance handles the delivery mechanics and decides how to deliver from what the client requested. It calls the function in different contexts, and the author does not need to tell them apart.